A registered OpenTelemetry tracer provider is the condition that makes the Anthropic Ruby SDK emit spans. A span is a trace record of one operation. Once the Ruby application has registered a provider, the SDK emits one for each request that it sends, for example when `anthropic.messages.create` sends a request to the Claude API. The spans can then be sent on to an observability platform.